**Getting Anthropic to trust an external identity provider**

An organization that wants Anthropic to trust its external OIDC identity provider for workload identity federation has to register that provider as an issuer. The trust covers the jwt-bearer grant defined in RFC 7523. Registration produces a record of type `"federation_issuer"`, returned as a `FederationIssuer` object. In the Claude API, the operation that does this is Create Federation Issuer, called by sending a POST request to `/v1/organizations/federation_issuers` with an `org:admin` OAuth access token rather than an Admin API key.